**I left `skills` out of my Claude Code subagent so it wouldn't use any, but it invoked one anyway. Isn't that field the allowlist?**

It isn't. The `skills` field decides only which skills are preloaded into the subagent's context at startup, and it has no say over access. A subagent without the field can still find and invoke project, user and plugin skills while it runs, using the Skill tool.

To block skill invocation completely, take that tool away. Either give the subagent a `tools` list that doesn't include `Skill`, or add `Skill` to `disallowedTools`. This frontmatter uses the first approach:

```yaml
---
name: code-reviewer
description: Reviews code for quality and best practices
tools: Read, Bash
---
```